**So I was skimming the dependencies for the Claude and MongoDB RAG tutorial, and I get why there's a Claude library and a Mongo library. But `datasets` and `pandas` both sound like "data stuff". What's the difference?**

They come from different places and do different things. In the Claude Cookbook tutorial "How to build a RAG system using Claude and MongoDB" (March 6, 2024), `datasets` is part of the Hugging Face ecosystem and is installed for access to pre-processed, ready-to-use datasets. `pandas` is a Python data science library with data structures and methods for manipulating, processing and analyzing data. You can see `pandas`, imported as `pd`, at work when the notebook reads Parquet files with `pd.read_parquet` and joins the resulting DataFrames with `pd.concat`.